**Briefing for a finance partner: how the Claude Enterprise plan type affects analytics data**

Whether a Claude Enterprise plan is usage-based or seat-based changes one of the four categories of data in the Claude Enterprise Analytics API and leaves the other three alone.

The three categories that describe engagement and adoption are available on all Enterprise plans:

1. User activity, which gives daily metrics for each user.
2. Activity summaries, which give daily, weekly and monthly active users at the organization level, along with seat counts and pending invites.
3. Project, skill and connector usage, with adoption breakdowns that include classic projects as well as the new projects experience.

The fourth category is cost and usage reports. On a usage-based Enterprise plan, these show token usage and cost over time, per user and for the organization. On a seat-based Enterprise plan, the same endpoints reflect usage credits only, so their figures should be labeled that way in any budget report.

One more point matters if finance is commissioning new work. The Claude Enterprise Analytics API's cost and usage endpoints, named `usage_report`, `cost_report`, `user_usage_report` and `user_cost_report` under `/v1/organizations/analytics/`, are legacy. An existing integration can keep calling them, because they remain supported. A new integration should be built on the Usage and Cost Analytics API, which provides token usage and cost data to both Claude Console and Claude Enterprise organizations. The legacy status stops at those four endpoints, so a report on monthly active users or seat counts rests on endpoints that are not legacy.